**Briefing for portfolio managers: what to expect from thesis-tracker**

**What it is.** Thesis-tracker is a skill that Anthropic publishes in its GitHub repository anthropics/financial-services, at `plugins/vertical-plugins/equity-research/skills/thesis-tracker/SKILL.md`, inside the equity-research vertical plugin. It keeps investment theses current for both portfolio positions and watchlist names, following key data points, thesis milestones and catalysts (upcoming events that could prove or disprove a thesis) as time passes.

**What you receive.** The deliverable is a thesis summary with three parts: the scorecard, which is a table showing the status of each supporting argument; the recent updates; and the current conviction level. It arrives as concise markdown or as a Word document. The skill names three settings for it, which are morning meeting discussion, portfolio review and risk committee presentation.

**The standards it applies.** A thesis must be falsifiable, and the skill puts the point this way: "if nothing could disprove it, it's not a thesis". Disconfirming evidence is to be tracked with the same rigor as confirming evidence. Reviews should take place at least quarterly, including quarters in which nothing dramatic has happened.

**Its limits.** The repository's README states that nothing in it constitutes investment, legal, tax or accounting advice. Its agents do not make investment recommendations or execute transactions, and their drafts are for review by a qualified professional. You are responsible for verifying outputs.